A hospital supply company's vice president has drawn up a list of five processes to automate and assigned an owner to each. Before sending it, he asks himself whether he actually knows where the slow spots are.

Boris Cherny, creator of Claude Code at Anthropic, raised this risk during his Office Hours conversation with DoorDash co-founder and CTO Andy Fang. Cherny argued that a top-down order to go automate a given workflow might pick the wrong workflow, or the wrong person to automate it. He tied the alternative to how innovation actually happens: give everyone the freedom to experiment, and different people across the organization will automate different things. Leaders will be surprised, he said, because "you might not even have known it's a bottleneck." Following Cherny's argument, the vice president would open up experimentation broadly and watch what his staff choose to fix.